**`server_tool_use` blocks without results in a paused response**

A `server_tool_use` block records Claude's call to a server tool such as web search. In a Claude Messages API response with `stop_reason: "pause_turn"`, one of these blocks may have no result block yet. It still belongs in the `assistant` message that continues the turn, because the response's `content` goes back unchanged. A response that includes a `container` adds one requirement: its ID is sent back as well, so the turn keeps its files. These steps apply to requests without the Resumable Messages beta.